Finding out which model, service tier, speed, input context window or token type lies behind a Claude API charge needs two conditions in the legacy `GET /v1/organizations/cost_report` response: the item is a token cost, and the request groups by `description`. Otherwise `model`, `service_tier` (`"batch"` or `"standard"`), `speed` (`"standard"` or `"fast"`), `context_window` (`"0-200k"` or `"200k-1M"`) and `token_type` are all `null`. A token cost lacking a model ID leaves `model` as `null` too. Filled values look like this:

```json
{
  "context_window": "0-200k",
  "model": "claude-opus-5-5",
  "service_tier": "standard",
  "speed": "standard"
}
```